**Found a third-party "OpenAI-style" client library. Fine for reaching Claude? And which URL and model string go in it?**

Use an official OpenAI SDK. That is a requirement of Claude's OpenAI SDK compatibility layer, the feature that lets OpenAI SDK code call the Claude API for testing and comparison. Set the base URL to the Claude API endpoint, `https://api.anthropic.com/v1/`, and set the model name to a Claude model such as `claude-opus-5-6`. In Python:

```python
import os

from openai import OpenAI

client = OpenAI(
    api_key=os.environ.get("ANTHROPIC_API_KEY"),
    base_url="https://api.anthropic.com/v1/",
)

response = client.chat.completions.create(
    model="claude-opus-5-6",
    messages=[{"role": "user", "content": "Name three prime numbers."}],
)
```

The `api_key` value also changes: it must be a Developer API key from the Claude Console. A personal or service account key scoped to the organization additionally needs the `anthropic-workspace-id` header on every request.